**`limit`, `offset` and `include_worktrees` on `list_sessions()`**

`limit` and `offset` paginate `list_sessions()`, the Python Agent SDK function that lists past sessions. `limit` defaults to `None` and caps how many sessions are returned. `offset` defaults to `0` and skips that many sessions from the start of the sorted results. A third parameter, `include_worktrees`, defaults to `True` and includes sessions from all worktree paths when `directory` is inside a git repository.

```python
from claude_agent_sdk import list_sessions

second_page = list_sessions(directory="/path/to/project", limit=10, offset=10)
```